**Q: We use Graphite stacks. Running `/code-review` in Claude Code with no arguments reviews the whole stack, correct? Also, where did the "Important" tag go?**

Not since Claude Code 2.1.347. That release changed `/code-review` with no target to review only the current branch of a Graphite or git-town stack. To review all of it, give the target yourself:

```
/code-review origin/main...HEAD plus uncommitted changes
```

The same release reworked the labels on findings. Findings about security or about your `REVIEW.md` became labeled, and "Important" was removed, because any finding with no label is important. An unlabeled finding is therefore not a minor one.